**Hit `` `compaction` cannot be used with a running or late `tool_result` `` and still need a shorter conversation. What's the order of operations?**

First, leave the `compaction` parameter out of your Claude Messages API request. It belongs to compaction on demand and can't be combined with the running or late results of async tools. Next, look through `messages` for a `compaction` block that compaction on demand returned earlier.

If there's no such block, use compaction at a token threshold, a `context_management` edit that works with async tools.

If the block is there, the API rejects threshold compaction for that request. Turn the async calls into ordinary calls, each with one final result, and the `compaction` parameter becomes usable again. Those edits invalidate the prompt cache from the first edited message on and can fail the prefix check when responses have thinking blocks.